A finance analyst opens a spreadsheet from the legal department and sees the same subsidiary on four different lines. He wonders whether the file contains duplicates.

The file is the CSV export of the entity-compliance skill in Anthropic's claude-for-legal corporate-legal plugin, produced with `/corporate-legal:entity-compliance --export`, and the repetition is by design. The export has one row per filing per jurisdiction. An entity gets multiple rows, one for each jurisdiction × filing type combination, so a subsidiary with two filing types in each of two states occupies four rows.

The columns are:

```
Entity Name, Entity Type, State of Formation, Formation Date, Status,
Registered Agent, Jurisdiction, Qualification Type, Filing Type, Due Date,
Last Filed, Last Fee, Good Standing Confirmed, Notes
```

To tell the four lines apart, he compares the Jurisdiction and Filing Type columns.